`runner.generate_tool_call_response()` executes tools

On the beta tool runner in the Claude API's Python SDK, `runner.generate_tool_call_response()` produces the `tool_result` user turn, and calling it executes the tools. It is therefore safe to call only after the turn's `stop_reason` has been checked. When that value is anything other than `tool_use` or `pause_turn`, the loop stops there and the method is never called for that turn.

```python
runner = client.beta.messages.tool_runner(..., stream=True)
for stream in runner:
    message = stream.get_final_message()
    if message.stop_reason not in ("tool_use", "pause_turn"):
        break
    result = runner.generate_tool_call_response()
```